Before letting Claude near his inbox, a sales director wants to be sure nothing gets sent or edited until he has seen it. With the Microsoft 365 connector, Claude searches and reads without asking once connected; that is the default. Changes such as sending mail or updating a file can also happen unprompted in some settings, so he checks three places before he requests one. First is **Permission mode** in the message box, if it has that setting, where he selects **Manual**. Second is **Tool permissions** for **Microsoft 365** in his connectors list, where he selects **Needs approval** for tools that make changes. Third is each scheduled task, which has an approval mode of its own that he sets to **Manual**. On Team and Enterprise plans, an Owner or Primary Owner can limit these choices.